`/build-zoom-bot` is a slash workflow in the partner-built Zoom plugin for Claude, which is kept in Anthropic's `anthropics/knowledge-work-plugins` repository on GitHub. The plugin implements its slash workflows as skills under its `skills/` directory, and this one is defined in `partner-built/zoom-plugin/skills/build-zoom-bot/SKILL.md`. Its purpose is building a Zoom meeting bot, a recorder, or a real-time media workflow. The skill file declares its name in front matter:

```yaml
name: build-zoom-bot
```